Ingrid, an automation engineer, has checked each tool of her Python MCP (Model Context Protocol) server in isolation. Her worry is the combination: the editing tool reports success, but she has no proof that the document actually changed.

Running tools back to back in the MCP Inspector gives her that proof. The inspector is the browser-based testing tool in the Python MCP SDK, and it lets her test several tools in sequence to verify complex workflows. From the Tools tab she runs `edit_document` to modify a document. Immediately afterward she selects `read_doc_contents`, enters that document's ID in `doc_id`, and runs it. Because the inspector keeps server state between tool calls, the returned data should include her change, confirming that the edit was applied correctly.